Inference hooks, the Claude Enterprise feature that gets an allow or deny verdict on governed prompts from an organization's AI security server, come with three controls for adoption: shadow mode, a rollout percentage, and role exclusions. Anthropic describes these as the means by which an organization can turn enforcement on at its own pace.